An intern on a bank's internal tools team is asked to script the removal of an outdated install rule on a company add-on. Before writing code, he has to fill in a request form that says what kind of key he needs and with which permission.

The call he will make is Remove Plugin Installation Setting in the Claude Plugins API, available to Claude Enterprise organizations only. Its accepted credential is an Admin API key with the `write:plugins` scope, so that is what belongs on the form. The key goes in the `Authorization` header as a bearer token:

```bash
curl https://api.anthropic.com/v1/organizations/plugins/$PLUGIN_ID/installation_settings/$TARGET \
    -X DELETE \
    -H 'anthropic-version: 2026-10-21' \
    -H "Authorization: Bearer $ANTHROPIC_API_KEY"
```

In this command `$ANTHROPIC_API_KEY` holds the Admin API key, and `$TARGET` is either `organization` or an RBAC Group's ID.